An agent on Claude 4 or a later model might work through independent operations one tool call at a time when they could be issued in a single response. Two levels of system prompt encourage parallel calls. The heavier one, wrapped in `<use_parallel_tool_calls>` tags, is recommended when default behavior falls short. The lighter one is the basic line, which reads: "For maximum efficiency, whenever you need to perform multiple independent operations, invoke all relevant tools simultaneously rather than sequentially."